Wen uses `fish` as an everyday shell and also has a newer `bash` installed through Homebrew. Wen wants the commands Claude runs to use that newer `bash`, because the project's scripts were written for it.

The environment variable `CLAUDE_CODE_SHELL` sets the shell Claude Code uses to run Bash tool commands. It accepts a path to a `bash` or `zsh` binary; other shells such as `fish` are not supported. Wen adds it to `~/.claude/settings.json`:

```json
{
  "env": {
    "CLAUDE_CODE_SHELL": "/opt/homebrew/bin/bash"
  }
}
```

If the value is not a working `bash` or `zsh` path, Claude Code ignores it and falls back to auto-detection. Auto-detection uses `$SHELL` when it points to `bash` or `zsh`. Otherwise it picks the first working `zsh`, then `bash`, found on `PATH` and in standard install locations.